# "The call succeeded, so who got charged?" A pairing session

Two engineers are testing Linked billing, the beta Claude Platform OAuth feature that bills Claude API requests to a customer's Claude organization. Their test customer is a second organization that the team owns.

**Ines:** My request to `claude-opus-5-6` with `bill_to` set to `"user_profile"` returned text. Which response field names the payer?

**Tomas:** There isn't one. A successful billed request looks like any normal response, so the proof is in the Claude Console. Confirm the link first. Our User profiles page should mark the profile **Linked**.

**Ines:** That status isn't showing for me.

**Tomas:** Only members with the Admin role can see it. The other check is our app's **Overview** tab, where the customer should appear under **Linked customers** with the connection ID that we saved from the code exchange.

**Ines:** It matches. Now the money.

**Tomas:** Switch to the test customer's organization and open https://platform.claude.com/keys/linked-platforms. That page admits members with the Admin or Billing role. Our app's spend this month against the cap updates within about a minute.

**Ines:** The spend moved, but cost and usage for the month didn't.

**Tomas:** Those figures refresh every few hours, so a lag there is expected.

**Ines:** What should our own side display?

**Tomas:** On https://platform.claude.com/customers/user-profiles, the request adds to **Requests** and **Tokens**, while **Your spend** leaves it out, since the customer paid. That page updates about once an hour, and a single request can take a few hours to turn up. For a quick answer, use the customer's spend figure.